**Searching only a blog section: possible, with a caveat**

Pointing an agent at one area of a site, such as `example.com/blog`, means adding a path after the hostname. Claude Managed Agents (beta header `managed-agents-2026-04-01`) permits this for just one web tool. A query string or fragment cannot come along, since `?` and `#` are banned from the path, together with spaces and `$ , | ^ !`. The caveat is in the matching: the search provider applies URL patterns rather than strict host rules, so a plain hostname is still the better choice. The tool that allows the suffix is `web_search`, not `web_fetch`.